Keeping an `org:admin` token for the Claude API away from a proxy or gateway takes care at three moments with the `ant` CLI: the login, the saved profile, and every later command. Log in with an explicit host, then overwrite the saved one, since a profile that already exists retains the base URL from its first login:

```sh
ant auth login --profile admin --admin --base-url https://api.anthropic.com
ant profile set base_url https://api.anthropic.com --profile admin
```

The `--admin` flag requires `ant` 1.39.0 or later. After that, begin every command on the profile with `env -u ANTHROPIC_BASE_URL`. All three steps apply when the proxy is named in `ANTHROPIC_BASE_URL`.